A computer science student is writing her first Fastly Compute app in Rust. She has found Fastly's bundle of skills for coding agents and has two questions: must she install all of it, and must she call up each piece by hand?

With the Fastly Agent Toolkit, a plugin that Fastly lists in the Claude plugin marketplace, the answer to both is no. The six skills are installed individually according to the user's workflow. For developing Fastly Compute apps in Rust, the listing's example is to add the `falco` and `viceroy` skills. Falco handles VCL linting, testing, simulation and formatting, while Viceroy provides local WASM-based Compute execution and testing for Rust projects. Once installed, the skills activate automatically based on context, so she simply describes her task in a prompt.